`BetaManagedAgentsBudget::limit(cap)` defines the spending cap of a Claude Managed Agents (beta) session in the Rust SDK. Its argument is a `BetaMonetaryAmount`, built from an amount string in cents and a currency. The resulting budget is passed to `.budget(...)` on the `SessionCreateParams`. Below, `"2500"` caps the session at $25.00.

```rust
let cap = BetaMonetaryAmount::builder().amount("2500").currency(BetaCurrency::Usd).build();
let params = SessionCreateParams::builder()
    .agent(&agent_id)
    .environment_id(&environment_id)
    .build()
    .budget(BetaManagedAgentsBudget::limit(cap));
```